**Q: Every mention in one channel returns "That environment or repo isn't configured for Claude Code. Check claude.ai/code and try again." Does each person have to go set something up there?**

The cause is on the admin side. In Claude Tag, this message means that the scope's pinned environment, the one chosen for sessions in that place to run on, isn't set up. Creating an environment at `claude.ai/code` won't solve it: environments made there belong to an individual account and never appear in the Claude Tag environment picker. If the environment you want isn't in the picker, create it as an organization-shared environment from the **Cloud environments** page in admin settings (`claude.ai/admin-settings`), pin it on the scope, and test in a new thread.